**A blocked file that was printed in the terminal**

Dana, a DevOps engineer, has a `Read` permission rule that hides a configuration file from Claude. While debugging, she prints that file in VS Code's integrated terminal and assumes the rule still covers it.

The rule doesn't filter that text. In the Claude Code VS Code extension (version 2.1.339 or later), Claude can look up terminal text, and `Read` rules, hooks on the `Read` tool, and the sandbox don't filter it. The extension masks likely secrets but can miss some.

Anyone who relies on those mechanisms to hide files should have Claude ask first. Dana adds an `ask` rule for the tool that reads the terminal to `~/.claude/settings.json`:

```json
{
  "permissions": {
    "ask": ["mcp__claude-vscode__getTerminalCommands"]
  }
}
```

With this rule in place, Claude asks her before it reads her terminal.